**Safety Case response window: 7 days, readable message or not**

Every Safety Case comes with a 7-day window in which to respond. That window holds even when the Safety Cases API can't return a flagged message. You might reconstruct the message from its Transcript in the workspace's Case bucket, or from your own logs when no Transcript exists. Whichever of the two you used to investigate, your response to the Safety Case is still due inside the same 7 days.